**Finetuning Claude on Amazon Bedrock: the four stages**

Finetuning means training an existing model further on your own examples so that it suits a custom task. The Claude Cookbook tutorial "Finetuning Claude 3 Haiku on Bedrock", published August 19, 2024, carries out this process on Amazon Bedrock in Python, using the `boto3` library:

```python
%pip install boto3
import boto3
```

The work falls into four stages.

*First, prepare the data.* Bedrock finetuning takes a JSONL file, which is a file that holds one JSON object on each line. Every line is one example conversation with this shape:

```json
{"system": "<optional_system_message>", "messages": [{"role": "user", "content": "user message"}, {"role": "assistant", "content": "assistant response"}, ...]}
```

*Second, put the file on Amazon S3.* The training data should be available on S3, so the tutorial copies the local file into a bucket that you control:

```python
dataset_path = "datasets/json_mode_dataset.jsonl"
bucket_name = "YOUR_BUCKET_NAME"
s3_path = "json_mode_dataset.jsonl"
s3 = boto3.client("s3")
s3.upload_file(dataset_path, bucket_name, s3_path)
```

*Third, launch the finetuning job.* The job is started through `boto3` and is pointed at the S3 location of the uploaded dataset.

*Fourth, host and call the result.* A finished training job does not by itself give you something to send prompts to. The finetuned model has to be hosted with Provisioned Throughput in Amazon Bedrock, and once it is ready there, it can be invoked through the Bedrock API.

Each stage supplies the next one: the JSONL file is what gets uploaded, its S3 location is what the job trains on, and the custom model from the job is what Provisioned Throughput hosts.